For months, the developer of a restaurant-menu translation tool has estimated spending by adding up numbers from the app's own logs in a spreadsheet. She tries to pull official figures with the app's credentials and gets HTTP 403.

Claude Models on Google Cloud (Anthropic managed) has organization-level usage and cost reports, controlled by two IAM permissions:

```
usageAnalytics.list  GET /v1/organizations/usage_report/messages
usageAnalytics.list  GET /v1/organizations/analytics/usage
costAnalytics.list   GET /v1/organizations/analytics/cost
```

The app runs as `roles/claude.user`, which covers workspace resources and can't read these reports. `roles/claude.viewer` can't either, although both permissions end in `list`. Of the three predefined roles, only `roles/claude.admin` includes them.

An identity granted `roles/claude.admin` on the Google Cloud project can replace the spreadsheet with these calls. The role brings everything in the User role plus other organization permissions, such as `externalKeys.*` for encryption key registrations.